**After topping up a Managed Agents session's spend limit, should my code send a "please continue" message to wake the agent?**

Not for work that the budget paused. In Claude Managed Agents (beta), a session that reaches its budget goes idle with the stop reason `budget_reached`, and the way to resume it is a session update that changes or removes the budget. Once the update is accepted, the paused work resumes automatically and no further client action is needed.

If the session has workflow runs, each run that the budget paused gets a `workflow_run.status_running` event. The exception is a run that a `user.interrupt` paused. It stays paused after the update, and continuing it takes a `user.message` asking the agent to continue its runs.